**Message formatting restriction: programmatic versus client-side calls**

The message formatting restriction in programmatic tool calling limits what a Claude API reply may contain. While tool calls made from code execution (`code_execution_20260120` or later) are pending, the response message must consist of `tool_result` blocks only. No text content is permitted, even when it is placed after the results. Regular client-side tool calls are outside this restriction, so a reply to them may carry text content following its tool results.